New hires on Hana's team follow a wiki page to find the formatter add-on that everyone else uses with Claude Code, and half of them skip a step. Two keys in the committed `.claude/settings.json` replace most of that page:

```json
{
  "extraKnownMarketplaces": {
    "acme-tools": {
      "source": {
        "source": "github",
        "repo": "acme-corp/claude-plugins"
      }
    }
  },
  "enabledPlugins": {
    "code-formatter@acme-tools": true
  }
}
```

`extraKnownMarketplaces` registers the team's plugin marketplace, here the GitHub repository `acme-corp/claude-plugins` under the name `acme-tools`, on every clone. The entry takes effect only after a person trusts this folder itself; trusting a parent folder alone isn't enough. `enabledPlugins` then switches on `code-formatter` from that marketplace. One manual step stays on Hana's wiki: a plugin from an external source such as a GitHub repository must still be installed once by each person.